Inter, Roboto and Arial are cited as generic fonts that Claude should steer away from when building a frontend under the prompt guide from Anthropic's AWS re:Invent 2025 demo. The guide wants distinctive typography suited to the design context in their place. This instruction comes from the `<use_interesting_fonts>` prompt block in `prompts/FRONTEND_AESTHETICS_GUIDE.md`, found in the archived GitHub repository `anthropics/riv2025-long-horizon-coding-agent-demo`.